**Briefing: Access and Permissions in the Embat Plugin for Claude**

*What the plugin is for.* The Embat plugin's listing in the Claude marketplace presents it as a way to bring a treasury management system into AI work. The wording is: "Make your treasury management system a native part of your AI workflow, without leaving the conversation." The treasury questions are asked, and the replies arrive, inside the Claude conversation.

*How it connects.* Under its tools heading, the listing names exactly one tool: `ask_tellme`. The listing's description refers to TellMe when it sets out the terms of access.

*Whether it can change data.* The listing states that TellMe is read-only. It describes a plugin for querying data held in Embat, and it describes no ability to write to that data.

*Whose permissions apply.* TellMe inherits the user's existing permissions, according to the listing. The stated consequence is that every reply is scoped to what the user can already see. The plugin, on this description, does not widen a person's view of the data in Embat.

*What this means for two colleagues.* Because scope follows the person asking, two users whose permissions in Embat differ would each receive replies limited to their own view.

*Status of these claims.* The read-only behavior, the inherited permissions and the scoping of replies are all statements made in the Embat plugin's marketplace listing.